A product marketer at a company on Claude Enterprise wants to post a launch deck where trade-show contacts can open it from one web address. In the deck's menu, the choice he needs is grayed out.

On Team and Enterprise plans, an artifact's Share menu offers "Only people invited," "Anyone at [your organization's name]," or "Anyone with the link." It shows "Only you" when no one has been added. He needs "Anyone with the link," which is available only when the External sharing setting is on or an Owner has allowed that artifact individually. When it is grayed out, the fix is to ask an Owner or Primary Owner.

There is one exception: in an organization with a HIPAA-ready configuration, Owners and Primary Owners can't turn this on.